Two conversion helpers, `to_json()` and `to_dict()`, are available on a message object in the Anthropic Python SDK. The message that `client.messages.create(...)` returns from the Claude API is a Pydantic model. Calling `to_json()` serializes that model, while calling `to_dict()` produces a plain Python dict. The example calls both helpers without arguments.

```python
message = client.messages.create(...)
print(message.to_json())  # serialize the Pydantic model
print(message.to_dict())  # plain dict
```